A page built by Claude in a chat can become a live website without the user downloading any files or arranging hosting. The request is a short phrase, "put this page online". The result is that same page, unchanged, hosted at its own web address with a contact form that delivers visitors' messages to the owner. Hosting of this kind comes from WeInc, a connector in the Claude marketplace.